**Claude Opus 5.6 is cheaper per token than Claude Opus 4.6, so I can reuse my token estimates and just apply the new price, right?**

Not safely. The per-token price is lower, but identical text can take more tokens on Claude Opus 5.6 than on Claude Opus 4.6. An estimate that pairs your old counts with the new price can therefore come out too low. Allow for higher token counts in both your limits and your estimates when you migrate Messages API code. The same step applies if you start from Claude Opus 4.5 or Claude Opus 4.1, which also cost more per token than Claude Opus 5.6.